To feed his login to a Python script that drafts auction-lot descriptions, a developer runs a `sed` pipeline that sticks `export` in front of each credential line. The shell can do this without text surgery.

`ant auth print-credentials --env`, from Anthropic's `ant` command-line tool for the Claude API, prints plain `KEY=value` lines with no `export`. They define `ANTHROPIC_AUTH_TOKEN` and, when the profile (the saved login) has a base URL, `ANTHROPIC_BASE_URL`. Evaluated alone, those lines aren't exported to child processes. Turning on `set -a` around the `eval` exports them automatically:

```sh
set -a; eval "$(ant auth print-credentials --env)"; set +a
python my_script.py
```

The Python SDK in the script then picks up `ANTHROPIC_AUTH_TOKEN`. Any `ANTHROPIC_API_KEY` should be unset beforehand, because the key wins over the token.